**`diagnostics`, `between_tools` and `ClientToolUnion` (Anthropic TypeScript SDK 0.129.0)**

`diagnostics` is the cache diagnostics field on `Message` and `MessageCreateParams` in the Anthropic TypeScript SDK. Version 0.129.0, released on 2026-09-28, brought cache diagnostics to general availability (GA) under that name. Two other names came with the release: `between_tools`, a new thinking type, and `ClientToolUnion`, a type for client-executed tools.